Under Legacy ZDR, a Zero Data Retention (ZDR) arrangement from Anthropic, traffic gets real-time safeguards but no automated safety monitoring. Anthropic doesn't store prompts or responses after the API response is returned, except where needed to comply with law or combat misuse. Enterprise Frontier Safeguards (EFS, in beta) is also ZDR, yet it handles monitoring differently. With EFS, automated systems that look for patterns of misuse across many requests analyze data stored in your own cloud account.